A newly hired engineer opens her employer's main repository and needs to find where a certain function is used. She asks a colleague what kind of company makes tools for finding one's way through so much code.

He points to Sourcegraph, a code intelligence company. It builds tools that let developers search and navigate code across an entire codebase, and it helps them understand and automate changes across large codebases. That matches her problem, because the search covers the whole codebase. Anthropic's Claude Enterprise case study on Sourcegraph lists it as a small company in the software industry, located in North America. The study also describes Sourcegraph as focused on open-source sustainability and community engagement, with a diverse user base whose feedback the company needed to process and act on efficiently.